**Custom connectors and desktop extensions in Claude**

A custom connector and a desktop extension are Claude's two ways of reaching a Model Context Protocol (MCP) server that the Connectors Directory doesn't list. A custom connector points Claude at a remote MCP server, which you add by entering its URL. A desktop extension is available in Claude Desktop and runs the MCP server on your own computer instead. If the service you want is already in the Connectors Directory, connect it from there rather than adding it by hand.